A head of engineering budgets several weeks for every developer who joins an unfamiliar project, and he wonders whether that allowance still makes sense. Anthropic's 2026 Agentic Coding Trends Report covers the question under the heading "Onboarding revolution." Onboarding here means getting up to speed on a new codebase or project.

The report makes one statement about the past and one about the future. In 2025, it says, the traditional onboarding timeline began to collapse from weeks to hours. For 2026, Anthropic anticipates that organizations will learn how to use this capability to its fullest, changing how companies think about talent deployment and project resourcing. The word "began" marks the 2025 change as under way and not finished. For his planning, the report's forecast concerns both the length of ramp-up and how people are assigned to projects.